**Q: Bearer token for my MCP server changed. How do I put the new one into the Claude API vault credential?**

Call the beta Update a Credential endpoint, `POST /v1/vaults/{vault_id}/credentials/{credential_id}`, with an `auth` object whose `type` is `"static_bearer"` and whose `token` is the new value:

```json
{
  "auth": {
    "type": "static_bearer",
    "token": "NEW_BEARER_TOKEN"
  }
}
```

The new `token` replaces the stored static bearer token. It must be between 1 and 8192 characters and can't contain control characters. This works only for a credential that is already of the static bearer type. Its `mcp_server_url` is immutable, so the update can change the token but can't point the credential at a different server.